**Worked example: preparing a market briefing with Claude Enterprise**

An analyst at a company on Claude Enterprise has to deliver a written briefing, a spreadsheet and a slide deck about a new market.

She begins by creating a project, which in Claude is a persistent workspace. She uploads last quarter's sales reports as reference files and writes custom instructions that describe her audience. Her conversations about the briefing stay grouped there. When she asks about earlier sales, RAG for projects, the feature by which Claude searches a project's uploaded files, grounds the response in her reports.

For the outside view she runs Research, Claude's deep research mode, which searches the web and combines what it finds into a comprehensive report. A quick question about a competitor's recent announcement needs less than that, so she uses web search, which adds current information in real time. To weigh three entry strategies with competing trade-offs, she turns to extended thinking for step-by-step reasoning.

Next come the deliverables. Claude can create and edit files, so she asks for the briefing as a Word doc, the projections as a spreadsheet and the summary as a presentation. She also requests a chart of the projections, since Claude produces visual and interactive content such as charts, diagrams and interactive web apps.

The briefing will recur each quarter, so she considers Cowork for the repeated steps. Cowork is a desktop agent mode in which Claude creates files, runs code and automates workflows. On Claude Enterprise, administrators enable and configure it for the organization.